To confirm that an agent's command ran in a sandbox pod, match the hostname it reports to a pod name in the output of `kubectl -n cma get pods`. On self-hosted Claude Managed Agents for Kubernetes, a missing pod may only mean that roughly 5 minutes have passed since the turn ended, the default point at which the pod is removed. Asking for `hostname` again fixes that. Where the quickstart starts its session in `compose-sandbox`, this test uses the environment named `default`.